When Claude Code managed settings install a hook plugin for Claude Desktop on 3P, a session may begin with that plugin's hooks missing unless one more setting is present. The remedy makes every new task and Chat conversation clone the marketplace ahead of its first reply, which is a reason to keep the repository small. Administrators turn it on in the `env` block of the managed settings with `"CLAUDE_CODE_SYNC_PLUGIN_INSTALL": "1"`.